An engineering manager had two kinds of requests from her team. Some developers wanted the strongest possible help on hard problems spanning a lot of code, and others just wanted replies as quickly as possible. Sourcegraph's AI coding assistant, Cody, offered a model for each, according to Anthropic's Sourcegraph case study. Users on the Cody Pro and Enterprise plans could take advantage of Claude 3 Opus, which the case study described at the time as Anthropic's most powerful model, with industry-leading coding abilities and long-context recall accuracy, meaning accuracy in recalling information from long inputs. Developers also had the option of Claude 3 Haiku, described as Anthropic's fastest model, for use cases where rapid responses were critical. Her first group matched Claude 3 Opus, and her second matched Claude 3 Haiku.